Dropping the suffix is the detail to watch when adapting a gateway smoke test to Claude Opus 4.7 or Claude Sonnet 5. Vertex-format requests name these models as `claude-sonnet-5` or `claude-opus-4-7` and carry no `@` date. Bedrock-format requests name them as `us.anthropic.claude-sonnet-5` or `us.anthropic.claude-opus-4-7` and omit `-v1:0`. The `claude-for-msft-365-install` setup wizard gives these IDs for verifying the Claude Office add-in's Outlook deployment.